Intelligent on-call automation is one of the example agent types in Anthropic's guide "Scaling agentic coding across your organization" (insights as of August 2025). It refers to agents that monitor system health, parse complex log files, correlate errors across microservices, and implement targeted fixes. Anthropic says these agents can handle routine incidents like memory leaks, database connection issues, or service scaling, and that they escalate only when human judgment is required.